A systems administrator is setting up Claude Desktop for a consulting firm and wants staff to use Anthropic's own plugin collections. He expected to look up and type each entry by hand, and he also wonders which options are still labeled as previews.

For third-party (3P) deployments, Claude Desktop v1.40609.0 (2026-08-27) added Anthropic's Cowork and Claude Code plugin marketplaces as prefilled entries. In the Setup window he goes to `allowedPluginMarketplaces`, the setting that lists permitted marketplaces, opens its Add menu, and picks the prefilled entries he wants. The same release removed the Beta label from three items: `allowedPluginMarketplaces` itself, the built-in GitHub MCP preset and `otlpTracesEnabled`.